**Failures an owner cannot see: the build-connector skill on silent errors**

Anthropic's Small Business plugin, published in the knowledge-work-plugins GitHub repository, includes a skill called build-connector that guides Claude in connecting a business owner's software. The skill keeps a list of "gotchas," or failure modes, and two of them concern harm that goes undetected.

Silent failure is one of them. A connector that stops working without saying so produces output that is confidently wrong, and the owner believes it. The pattern the skill marks as bad is returning an empty result when a fetch fails. A morning brief might then show no open work orders, and the owner would take that as true.

The remedy is to keep two outcomes separate. "No records" means the fetch succeeded and found nothing, while "could not fetch" means the data never arrived. Claude is told to distinguish them and to surface the second. The skill's example message reads:

```
Work orders: unavailable — ServiceTrade returned an auth error. This is a
connector problem, not an empty queue.
```

Data that arrives as a scheduled export needs its own check. The skill has Claude look at the file's age, and if the file is older than the expected interval, Claude says so.

The other undetected harm arises when a connector can change data. A write connector with no approval gate, meaning no step where the owner confirms a change before it happens, is a separate gotcha on the list. The skill's reasoning is that a connector able to modify the system of record unattended can do damage that nobody notices for weeks.